Progressive disclosure, in a Claude API workload, means shrinking the prompt prefix by deferring context until the model asks for it, for example by moving a large reference document behind a tool. It lowers the tokens carried in each prompt, but it does not automatically lower the cost of a completed task: the model may spend discovery turns fetching material it used to read inline. Validate such a change against the project's eval. On Anthropic's cookbook workload, wrapping the manual in a tool matched the configuration with explicit cache breakpoints on cost and gave back accuracy.